A lab manager, Fiona, asks Claude about using AI in her cell culture facility and receives a thoughtful essay when she wanted a practical plan. She never said what she was after or what she expected back. The 5-minute lesson "Set a clear goal for you and for the AI," part of Claude Academy's AI Fluency for Scientists (beta), addresses this gap. It teaches that two goals should be communicated clearly: the person's own goal, and the goal they have for the AI. Stating both helps Fiona get the kind of help she is looking for. The reason given is that the framing of a goal changes how the AI approaches the problem.